**Q: How can I have Claude Code, or one of its agents, work somewhere separate from my main checkout?**

Use a git worktree, which is a separate working directory of the same repository. Claude Code 2.1.49 added the `--worktree` flag (short form `-w`) to start Claude in an isolated git worktree:

```bash
claude --worktree
```

Version 2.1.49 also let subagents use `isolation: "worktree"` to work in a temporary git worktree. Claude Code 2.1.50 added `isolation: worktree` in agent definitions, so agents can declaratively run in isolated git worktrees. That release also added the `WorktreeCreate` and `WorktreeRemove` hook events, which enable custom VCS (version control system) setup and teardown when agent worktree isolation creates or removes worktrees.